A nursing student working night shifts can study only at odd hours, and she wants something that can explain her own lectures when she asks a question in plain words.

Spark.E, the AI tutor inside StudyFetch, is described as doing this kind of work. According to Anthropic's case study on StudyFetch, Spark.E is powered by Claude and provides tutoring support 24/7 in over 20 languages. It can analyze lectures and generate study materials. A student can put natural-language questions about course material to it, meaning ordinary phrasing with no special commands, and it offers explanations tailored to individual learning styles. For her schedule, the relevant feature is round-the-clock availability, and for her coursework it is the tutor's ability to work from lecture content.